**Q: What is Enterprise Frontier Safeguards?**

Enterprise Frontier Safeguards is an offering on the Claude Platform that Anthropic lists among its controls and safeguards for customer data. It combines two things. The first is the privacy of zero data retention, abbreviated ZDR. The second is a set of safeguards for detecting misuse, which Anthropic describes as "state-of-the-art." Eligibility is a condition: Anthropic says the offering gives this combination to eligible customers, not to every account. In Anthropic's words, it "gives eligible customers the privacy of zero data retention (ZDR) along with state-of-the-art safeguards for detecting misuse."